In-Client OAuth is the authorization method of the Zoom Apps SDK (`@zoom/appssdk`), the JavaScript library for web apps that run in Zoom's embedded browser. It uses PKCE and requires no browser redirect. The `zoom-apps-sdk` skill, part of the partner-built Zoom plugin in Anthropic's knowledge-work-plugins repository, includes an In-Client OAuth example in its path for newcomers and describes it as "Seamless authorization with PKCE".